Ravi's monitoring dashboard receives resource notifications from a Model Context Protocol (MCP) server. When a message arrives, his handler cannot tell which subscription produced it or which file changed, so it refreshes everything.

Both answers are inside the message in MCP specification 2026-07-28. The notifications `notifications/resources/list_changed` and `notifications/resources/updated` each carry `io.modelcontextprotocol/subscriptionId` in `params._meta`. The updated notification additionally names the changed resource in `uri`:

```json
{
  "jsonrpc": "2.0",
  "method": "notifications/resources/updated",
  "params": {
    "_meta": { "io.modelcontextprotocol/subscriptionId": 4 },
    "uri": "file:///project/src/main.rs"
  }
}
```

Ravi can match the subscription ID to the right subscription and use `uri` to refresh a single file. The specification's examples show the ID both as a number (`4`) and as a string (`"listen-1"`), so his handler should not assume one type.